**Why a Python MCP tool's text comes out as JSON**

When the text of a tool result is raw JSON and you wanted lines such as `Event: ...` and `Area: ...`, check what the function returns. In the Python Model Context Protocol (MCP) SDK, 2.4.0 or higher, returning a Pydantic model by itself makes that object's JSON the text of the result. Sending text that you formatted yourself, with the structured data next to it, is done by returning a `CallToolResult`, as the weather tutorial's `get_forecast` tool does.

```python
return CallToolResult(
    content=[TextContent(type="text", text="\n---\n".join(format_period(period) for period in forecast.periods))],
    structured_content=forecast.model_dump(mode="json"),
)
```

Here `format_period` is the tutorial's helper that turns one forecast period into text.